**Q: Suppose I leave Claude Code running in auto mode and it tries something risky. Does it stop and wait for me right away?**

Not at first. Auto mode uses a classifier that reviews each tool call before it runs. Actions that the classifier deems safe proceed automatically. Risky ones are blocked, and the block redirects Claude to take a different approach, so a single blocked action doesn't by itself bring the question to you. You get involved when the blocks pile up: if Claude insists on taking actions that are continually blocked, that eventually triggers a permission prompt to the user.